Before a monthly meeting, the office manager of a plumbing firm needs to know who still owes the firm money, which bills remain unpaid and what has been invoiced. She wonders whether Claude can reach those figures in MYOB, and she wants to see exactly what it can look up.

The MYOB plugin in the Claude marketplace, currently in beta, lists seven tools, which are the named operations the plugin provides:

```
myob_get_business_info
myob_get_financial_year_dates
myob_get_outstanding_customer_balances
myob_get_outstanding_payables
myob_get_profit_loss
myob_get_sales_invoice_totals
myob_get_standard_payment_terms
```

Going by their names, three line up with her questions: `myob_get_outstanding_customer_balances` for what customers owe, `myob_get_outstanding_payables` for unpaid bills and `myob_get_sales_invoice_totals` for invoiced sales. The remaining four name business information, financial year dates, profit and loss, and standard payment terms. All seven begin with `myob_get_`, and the listing describes the plugin's view of MYOB Business numbers as read-only.